**How to run a Zoom Probe SDK check, call by call**

These steps follow the lifecycle in the probe-sdk skill of the Zoom plugin, a partner-built Claude plugin in the anthropics/knowledge-work-plugins GitHub repository. The Probe SDK checks a user's device and network in the browser before real-time media begins. Apart from the two constructors, the calls below are written as signatures.

**1. Create the objects.** A `Prober` starts the lifecycle. A `Reporter` is optional and is meant for standalone feature or basic reports.

```js
const prober = new Prober()
const reporter = new Reporter()
```

**2. Ask for permission and request the devices.** The permission call covers both audio and video.

```text
requestMediaDevicePermission({ audio: true, video: true })
requestMediaDevices()
```

**3. Test audio and video individually.** These are the targeted diagnostics. The audio call takes input constraints, output constraints and a duration. The video call takes constraints plus an object with a renderer type and a target.

```text
diagnoseAudio(inputConstraints, outputConstraints, duration)
diagnoseVideo(constraints, { rendererType, target })
```

**4. Run the comprehensive diagnostics.** After starting them, stream the live stats and wait for the final report payload.

```text
startToDiagnose(jsUrl, wasmUrl, config, statsListener)
```

**5. Tear down and clean up.** Stop with `stopToDiagnose()` or `stopToDiagnoseVideo(stream?)`, where the question mark shows that the stream argument is optional. The same step includes releasing the media stream and the cleanup call.

```text
stopToDiagnose()
stopToDiagnoseVideo(stream?)
releaseMediaStream(stream)
cleanup()
```